# Worked example: when does a Claude Code variable change take effect?

This example follows one variable, `API_TIMEOUT_MS`, through an afternoon on a Linux machine. The shell commands are the same on macOS and WSL.

**Step 1: launch with a shell value.**

```bash
export API_TIMEOUT_MS="300000"
claude
```

Claude Code inherits `300000`. To get that value in every session, the developer would add the `export` line to `~/.bashrc`, `~/.zshrc` or the shell's profile file.

**Step 2: edit the profile while Claude Code runs.** The running session doesn't change. Shell variables are read at startup, so a different shell value matters only when `claude` is next launched.

**Step 3: save a settings file entry.** The developer puts this in `~/.claude/settings.json`:

```json
{
  "env": {
    "API_TIMEOUT_MS": "1200000"
  }
}
```

On save, the running session applies the new value to its environment. One exception exists: a feature that reads its variables a single time at startup, OpenTelemetry monitoring for instance, continues with its startup values until relaunch.

**Step 4: relaunch with both in place.** The shell says `300000` and the file says `1200000`. In most sessions the result is `1200000`, because Claude Code writes each `env` entry over the inherited value. Some sessions keep the shell's value instead, and a few variables get special handling.

**Step 5: delete the entry mid-session.** The variable isn't unset in the running session. Additions and edits are picked up on save, but a removal waits for the next launch of `claude`.